# Threads and sandboxes in Claude Tag

Claude Tag is Claude working inside a team's Slack channels. Each task it takes on involves a thread and a sandbox, and the two have very different lifespans.

The thread is durable. It stays in Slack, and everything Claude read and said in it is kept in the session's transcript on Anthropic's side. For as long as the session is kept, a reply lets it pick up where it left off. Removing messages in Slack, or deleting the thread itself, does not take them out of that transcript.

The sandbox is temporary. It is the computer where Claude runs commands and holds a task's working files. A few minutes after a session finishes its turn, the sandbox is released. The next message resumes the same session in a fresh sandbox, and this cycle repeats for as long as people use the thread.

This split determines what outlasts an idle period:

| Item | Survives idle time |
| :- | :- |
| The conversation and its context | Yes, while the session is kept |
| Channel memory | Yes |
| Work pushed, posted, or opened as a PR | Yes, in the external system |
| Files held only in the sandbox | No; Claude recreates them on request |

On a long task, ask Claude to push branches and post drafts along the way, so deliverables reach durable storage before the work ends.

A session starts the same way whether a person or a schedule triggers it. A tagged task runs in its thread's session and gives up its sandbox once the work finishes. A routine runs that same loop on a schedule, a channel watch, or a repository event. It uses the channel's connections, so a recurring digest or watcher has the access a typed request would have.